Looking for a switch that turns on logging in the Anthropic C# SDK leads nowhere: no such option exists. Request logging for Claude API calls is code that the application supplies itself, in the form of a middleware. The work has two parts. First, build the middleware by calling `Handler.Create()`. Second, when constructing the client, assign that middleware to the `Handlers` setting.